User approval comes before any comment, label or closure in the Claude Cookbooks issue workflow. So that the user can decide, Claude first lays out an Issue Summary, a Classification, a Validity Check, a Suggested Response, Suggested Labels and a Suggested Action. It next uses AskUserQuestion, one of its allowed tools, to ask about posting the reply, applying the labels and, where appropriate, closing. This approval gate is part of `.claude/commands/review-issue.md`, the review-issue command in anthropics/claude-cookbooks.